**Q: This is my first SSO rollout, and it's for our Claude organization. I figured I'd email only the people who will get access. Is that enough?**

Widen the audience. Before implementing single sign-on (SSO) for a Claude or Claude Console organization, the recommendation is to notify all employees about the upcoming migration and give them a clear timeline for when the change will occur. People outside the SSO application can be affected too. If "Require SSO for Claude" is enabled, those who aren't added lose access to their existing Free, Pro, Team, Max or Ultra accounts on your verified domain. A firm date tells them how long they have to save or export their conversation history.